**Does the Claude Code course test you after every section?**

*I'm planning my afternoon around Claude Academy's "Claude Code in action". I figured there would be a quiz at the end of each section, so how much time should I budget for all of them?*

There is only one quiz in "Claude Code in action", and it comes at the end of the course instead of after each section. Claude Academy labels it "Course quiz", marks it as "Quiz 1 of 1" and lists it at 3 minutes. You reach it right after the "Plugins" lesson. The item that follows the quiz is the completion badge.